`session.budget_reached`, `session.status_idled` and `session.thread_idled` can each relate to a Claude Managed Agents session pausing at its budget. `session.budget_reached` reports that the session reached the budget and paused, and it fires at most once for each budget value. `session.status_idled` covers a budget pause too, along with ordinary waits for input. `session.thread_idled` applies to child threads of a multiagent session, and one of its triggers is a subagent thread pausing because the session reached its budget cap.